Developers working in Python, TypeScript, Java, Go, C#, Ruby or PHP can reach Anthropic's hosted agent harness through an SDK, and curl works too. Those who prefer a command-line tool can get `ant` as a release binary, with `go install`, or through Homebrew:

```bash
brew install anthropics/tap/ant
```

Calls go to `https://api.anthropic.com/v1` with the header `anthropic-version: 2023-06-01`, and `?beta=true` appears at the end of the URL in many examples. The service behind these surfaces is Claude Managed Agents.